Imagine defining several agents on your own Claude Managed Agents server, running sessions, restarting the server, and finding all of it gone. That is the expected result when `cma-server` has no database, because its data then lives only in memory. For agents, sessions, and session history to survive a restart, a self-hosted Claude Managed Agents deployment needs a database, specifically PostgreSQL 16 or a later version.